Where does Anthropic actually spell out what it does with personal data? Tomás, a freelance translator, has been piecing together an answer from forum threads and a colleague's half-remembered remarks, and his notes contradict each other.

He can replace the hearsay with three resources that Anthropic names when asked about its approach to GDPR (the General Data Protection Regulation) and related issues:

1. The Privacy Policy
2. The Data Processing Addendum
3. Help Center articles

These explain how Anthropic handles personal data, whether it comes directly from consumers or Anthropic is acting as a processor for its customers. Tomás can check each claim in his notes against these three and cite them by name when his colleague asks where the information came from.